**Q: When did DoorDash start using Claude Code, and when did it really take off there?**

DoorDash introduced Claude Code, a coding agent, "sometime in 2025," according to co-founder and CTO Andy Fang. He gave that date in an Office Hours conversation with Boris Cherny, creator of Claude Code at Anthropic. The introduction and the takeoff came at different times. Fang placed the "true inflection point" probably at the beginning of 2026 or late in 2025. Since that point, he said, DoorDash had seen a correlation between the adoption of Claude Code and throughput for its teams, which he discussed in terms of coding velocity. Correlation was his word for the relationship.